**Q: I've always understood that consumer companies put a bigger share of revenue into marketing than companies selling to businesses. Does the campaign-plan skill in Anthropic's marketing plugin agree?**

Yes. Under its percentage-of-revenue method, which sizes the marketing budget as a share of company revenue, the campaign-plan skill gives an industry benchmark of 5-15% of revenue for marketing. B2B (business-to-business) companies typically fall at 5-10%, and B2C (business-to-consumer) companies at 10-15%. The skill gives a separate, higher range based on company stage: startups and growth-stage companies often invest 15-25% of revenue in marketing. The skill is part of the marketing plugin in the anthropics/knowledge-work-plugins repository and runs as `/campaign-plan`.